**Can I paste a link to a blog post into Claude and have it read the whole thing, or do I have to copy the text in by hand?**

Pasting the link works as long as "Web search" is toggled on. The feature is called web fetch: when you provide a specific URL, Claude retrieves content directly from that page. It can then access and analyze the full content of articles, blog posts and other web pages that you want to discuss.

To turn it on, click the "+" button in the lower left corner of the chat window and select "Web search." Web fetch counts toward your usage limits, and on a free Claude account a long article can consume a significant portion of them.